**Q: I'm new to this. If I send a little request to load my context into Claude's cache ahead of time, when should I fire it? After the user has typed a few words?**

Earlier than that if you can. The best practice for speculative prompt caching, a Claude Cookbook pattern for the Claude API, is to start cache warming as early as possible, for example the moment a user focuses an input field. Warming here means sending a 1-token request containing the large context so that it is cached before the question is submitted. Because this work runs in parallel with the user's input, beginning at focus lets cache creation overlap with the whole time the person spends writing.